**Do I need to already be a Quickchat customer to connect the Quickchat AI plugin in Claude?**

No existing account is required, though you do need one by the time you are connected. When you first connect the Quickchat AI plugin, you either sign in to Quickchat or create a free account, according to its Claude marketplace listing. Someone who already has a Quickchat login signs in with it, and a newcomer creates the free account at that step. The plugin itself is for building a customer support AI Agent from your website, trying it with a real customer question and putting it live.